**Am I right that the dates I get back from the `anthropic_skill` data source are ISO 8601 strings and not numbers?**

Yes. The `anthropic_skill` data source in the Anthropic Terraform provider (`anthropics/anthropic`) has two time attributes, `created_at` and `updated_at`, and both are Strings containing ISO 8601 timestamps. `created_at` records when the skill was created, and `updated_at` records when the skill was last updated. They are read-only, so you read them from the data source and cannot set them in its block.

```hcl
data "anthropic_skill" "example" {
  skill_id = var.skill_id
}

output "skill_last_updated" {
  value = data.anthropic_skill.example.updated_at
}
```